When only one kind of rate-limit group matters, such as the web search limits of your organization, the Claude API can filter the list before returning it. The kinds available for filtering are `"web_search"`, `"token_count"`, `"skills"`, `"model_group"`, `"files"` and `"batch"`, six in total. Put the chosen value in the optional `group_type` query parameter of the beta endpoint `GET /v1/organizations/rate_limits` (List Organization Rate Limits).

```bash
curl "https://api.anthropic.com/v1/organizations/rate_limits?group_type=web_search" \
    -H 'anthropic-version: 2026-10-21' \
    -H "Authorization: Bearer $ANTHROPIC_API_KEY"
```